**Code review: raising the token limit in a Go tool runner loop**

*Change description:* "Uses the beta tool runner from the Claude Go SDK with Claude Opus 5.6. Sets a higher `MaxTokens` inside the loop so that the last response is dropped and retried."

```go
runner := client.Beta.Messages.NewToolRunner(
	[]anthropic.BetaTool{getWeather},
	anthropic.BetaToolRunnerParams{
		BetaMessageNewParams: anthropic.BetaMessageNewParams{
			Model:     anthropic.ModelClaudeOpus5_6,
			MaxTokens: 1024,
			Messages: []anthropic.BetaMessageParam{
				anthropic.NewBetaUserMessage(anthropic.NewBetaTextBlock(
					"What's the weather in San Francisco?",
				)),
			},
		},
		MaxIterations: 10,
	},
)

for {
	message, err := runner.NextMessage(ctx)
	if err != nil {
		log.Fatal(err)
	}
	if message == nil {
		break
	}
	runner.Params.MaxTokens = 2048
}
```

**Construction and stepping look right.** The tool runner automates tool execution and conversation state. `NewToolRunner` takes the slice of tools (here the predefined `getWeather`) and a `BetaToolRunnerParams` that wraps the request fields plus `MaxIterations`. Each `NextMessage(ctx)` call advances the loop, and breaking on a `nil` message is correct, since `nil` signals a finished conversation.

**The assignment works.** `Params` is a public field on the runner. Anything you change there between `NextMessage(ctx)` calls takes effect on the following API request, so that request carries a limit of 2048.

**The description is wrong about dropping the response.** That expectation fits the Java tool runner, where calling `runner.setNextParams()` inside the loop discards the message just yielded, skips the automatic append, and sends the new parameters unchanged. Go differs from the other SDKs: the runner appends the assistant message and tool results in every case, and touching `runner.Params` has no influence on that step.

**Requested change:** keep the code, and reword the description to say that the higher limit applies to later requests while the history continues to be appended automatically.